Mockups keep causing trouble for Elena, a product designer: the team picks a signup screen, and then it turns out the design can't be built as drawn. She wants options that are buildable from the start.

Among the ideas Anthropic gave on June 18, 2026 for artifacts, the live, shareable pages that Claude Code builds, is one for designers and frontend engineers. It proposes several UX directions for a screen, each built from the team's real components so the chosen one is shippable:

```
Give me an artifact with 5 UX variations of this signup form, built from our component library.
```

For software engineers, Anthropic suggests a PR or bug walkthrough pulled from the diff and the code around it. For staff engineers and architects, it suggests a map of how a service fits together, drawn from the real import graph instead of a whiteboard.